**Q: Newbie question. My Claude Managed Agents agent needs to log in to an MCP server. What steps do I take in Java, and in what order?**

Use a vault, the beta Managed Agents object that holds MCP server credentials. The agent declares the server by name and URL with no auth, so secrets such as OAuth access tokens stay out of the agent object. Three steps connect the secret to a run:

1. Create the vault with `client.beta().vaults().create(...)`.
2. Add a credential for the MCP server's URL with `client.beta().vaults().credentials().create(vault.id(), ...)`.
3. Attach the vault when you create the session, using `.addVaultId(vault.id())`.

```java
var session = client.beta().sessions().create(SessionCreateParams.builder()
    .agent(agent.id())
    .environmentId(environment.id())
    .asyncTools(BetaManagedAgentsSessionAsyncToolsEnabledParams.builder().build())
    .addVaultId(vault.id())
    .build());
```

The agent and the environment must already exist when the session is created.